Cost and latency goals are two of the objectives available when hill-climbing a Claude-powered app against a fixed eval. A cost goal cuts cost per request, and a latency goal cuts latency. Both carry the same condition on quality: the headline metric, the eval's main quality score, is held within noise of its baseline value while the targeted number comes down.